**Handoff note: the messages half of the travel agent's audit**

You are taking over the preserved thinking review of our trip-planning agent, which calls Claude Sonnet 5.5 through the Claude API. On that model, each `thinking` block is bound by its `signature` to the system prompt, tools and messages before it, so rewriting sent messages drops the later reasoning or fails the request.

**What the scan can point you to.** `python3 shared/preserved-thinking-migration/prefix_diff.py --scan path/to/repo` has patterns for the history side: slices of the messages array, tool results trimmed after the fact, reminder tags removed with a regex, filtered thinking blocks, round trips through our own message model, media caps and URL re-signing. Treat each hit as unconfirmed. You may skip the scan, but you may not skip the manual read below, however the scan turns out.

**Read these three areas.**

1. *History management.* Follow every path that shortens, summarizes, reorders or rewrites something already sent. Look for sliding windows, keep-last-N, client-side summaries, "micro-compaction" of old flight-search results and caps on attached photos. Open the error handlers too, because recovery from a context-length error counts. If you find a summary, write down whether any turns are replayed verbatim after it, since that decides which fix recipe applies.
2. *Persistence and resume.* Travelers return to saved trips days later. Check whether the replay comes from the stored wire JSON or is rebuilt from database or ORM objects. Then check whether a restart, resume, deploy or new template version renders the system prompt or opening message again.
3. *Sessions.* Group trips put several people on one itinerary. Determine whether a shared session key or multiplexed users could send a thinking block from one conversation under another.

Confirm each suspect with the pair diff of consecutive requests or the API's response before reporting it.